**What is the `.into()` doing after `from_file_id`?**

*Experienced Rust dev, first week with the Anthropic SDK. In a Files API snippet the document line ends in `.into()` and the text line doesn't. What's going on, and what do I import?*

`DocumentBlockParam::from_file_id(&file.id)` builds a document block from the ID of an uploaded PDF, and the ID is passed by reference. The `.into()` converts that value into a content block, so it can share one array with the block that `ContentBlockParam::text` produces:

```rust
use anthropic::types::messages::{ContentBlockParam, DocumentBlockParam};

let question = MessageParam::user([
    DocumentBlockParam::from_file_id(&file.id).into(),
    ContentBlockParam::text("Summarize this report."),
]);
```

`file` is the object returned by `client.files().upload(upload).await?`. Both block types come from `anthropic::types::messages`, as the `use` line shows, and the result is a single user message carrying the PDF reference and the instruction.